**When a model can't be switched on or off for a Claude Enterprise role**

An admin editing a custom role in Claude Enterprise may see a model listed that refuses to turn on. That model is disabled for the whole organization, and the fix is to enable it first in Organization settings > Models. The opposite case also exists: Haiku models can't be turned off, since they stay on for every role. Apart from those exceptions, each model can be switched on or off per role under Model access on the role's Models tab.